**I typed `"20 0 * * 5"` for a Friday 8 PM agent run, and the preview times look wrong. What did I mix up?**

The first two fields are swapped. A scheduled deployment in Claude Managed Agents (beta) reads its `expression` as standard POSIX cron, five fields in the order `minute hour day-of-month month day-of-week`. Your string means minute 20 of hour 0, which is 12:20 AM on Friday. Put the minute first, and give `timezone` as an IANA identifier such as `"America/New_York"` or `"America/Los_Angeles"`. This JSON `schedule` fires on Fridays at 8 PM New York time:

```json
"schedule": {
  "type": "cron",
  "expression": "0 20 * * 5",
  "timezone": "America/New_York"
}
```

Then check `schedule.upcoming_runs_at` in the response, which lists the next fire times, to confirm that it parsed as intended.